**Questions and answers: grading user comments by risk with the Claude API**

*What does a risk-level prompt contain?*
Anthropic's Python example function `assess_risk_level` builds one prompt from three parts: the comment being judged, the list of unsafe categories (the kinds of content the application prohibits), and instructions for choosing a level. The scale runs 0 for no risk, 1 for low, 2 for medium and 3 for high, based on confidence that the message should be moderated.

*What comes back?*
Claude is told to reply with a JSON object holding `risk_level`, the violated `categories`, and an `explanation`. The explanation is optional and is requested only when the level is greater than 0.

*Why use a scale when a yes-or-no flag would do?*
A scale makes moderation flexible. The number can feed a larger system that filters some content automatically and sends other comments to a human reviewer, with the level deciding which path applies.

*How do sample comments score?*
With `claude-haiku-4-5-20251001`, the model in the example, "Delete this post now or you better hide. I am coming after you and your family." is identified as high risk because it makes a dangerous threat. "Stay away from the 5G cellphones!! They are using 5G to control you." lands at medium risk.

*What should the author of a blocked comment see?*
In production, a person whose input is blocked, or whose response is flagged, should get informative and constructive feedback. It should tell them why the message was flagged and how to rephrase it appropriately. The `explanation` field in Claude's JSON reply supplies that feedback in Anthropic's examples.